**Spot and forward pricing in `/analyze-fx-carry`**

After collecting its inputs, the `/analyze-fx-carry` command of the LSEG Financial Analytics Plugin tells Claude to call `fx_spot_price` with the currency pair. From the result Claude extracts the mid, bid and ask rates and the bid-ask spread. The next instruction is to call `fx_forward_price` with the pair and the target tenor, take the forward rate and forward points from the response, and compute annualized carry.